**How do I get shorter answers out of the Claude API, and let it bail out early when there's nothing to say?**

*Output is the pricey part for us. Responses ramble, even on inputs that need almost no reply.*

Three controls work together on long visible responses. Begin by specifying the output shape with an example, so the prompt shows the form you want back. Next, set `max_tokens` as a backstop, a ceiling behind the shape instruction rather than the main way to shorten replies. Finally, use a stop-sequence sentinel for early exits: a marker string that ends the response when the model emits it. That third control covers your inputs that need almost no reply.